**What goes in `resources` on a Managed Agents session, and can any of it wait until later?**

The optional `resources` array on `client.beta.sessions.create()` in Claude Managed Agents lists the files, GitHub repositories and memory stores that the session needs. They are attached at startup to the container, the isolated compute instance where the agent's tools execute.

Memory stores cannot wait. They are session-create-only, and `resources.add()` cannot add one afterward, so a session that started without the store has to be replaced by a new one that lists it. In TypeScript, with `startupResources` as your array of files, repos and memory stores:

```ts
const session = await client.beta.sessions.create({
  agent: agent.id,
  environment_id: environmentId,
  resources: startupResources,
});
```